A platform engineer, Gabriel, is moving his team's hand-configured Claude Code integrations into one plugin. One is a local program that reads a token from the user's environment, and another is a hosted service reached over the network. He fears that packaging will cut off the token or force him to write a local wrapper around the hosted service.

Bundling them as plugin-provided MCP (Model Context Protocol) servers imposes neither cost. These servers have access to the same environment variables as manually configured servers, so the local program still finds its token. Plugins also support four transports, the ways Claude Code talks to a server: stdio, SSE, HTTP and WebSocket. Transport support may vary by server, so Gabriel should check which transport the hosted service offers before writing its entry.